**Q: One of our skills shows `"estimated_overage_spend": "1250"`. Did it really run up $1,250?**

That value means $12.50. The two monetary fields of the Claude API's Get Skill Usage endpoint (`GET /v1/organizations/analytics/skills`), `estimated_overage_spend` and `attributed_list_price`, are decimal strings in the minor unit of the row's `currency`, which for USD is cents. Parse them as decimals rather than integers, because `estimated_overage_spend` can contain fractional cents. The `currency` field is an uppercase ISO-4217 code. It is always "USD" when either amount is populated, and it is null whenever both amounts are null. The endpoint is available to organizations on a Claude Enterprise plan and needs an API key with the `read:analytics` scope.